**Which lifecycle events did Claude Managed Agents webhooks pick up at the end of June 2026? Updating our integration notes.**

Three groups were added on June 30, 2026: agent events, deployment events and deployment run events. Together they extended Claude Managed Agents webhooks to the agent, deployment and deployment run lifecycle.

One example for each group:

- **Agent events:** a new agent version was published.
- **Deployment events:** a deployment was paused.
- **Deployment run events:** a scheduled run failed.

The benefit to record in your notes is that an application could react to these changes without polling. A handler could, for instance, alert someone on a failed scheduled run when the webhook arrived, with no loop checking run status.